# Troubleshooting: testing and revising a Claude skill

These entries follow the skill-testing exercise in Claude Academy's AI Fluency for Scientists (beta) course. A skill is a set of written instructions that Claude opens for a matching job.

**The first output is disappointing.**
That is normal, since skills are rarely right on the first attempt. Run the skill, assess the output yourself, produce a better version, show it to Claude, and ask what it would alter in the instructions.

**You can't tell whether a good result came from the skill.**
Check where you ran the test. It belongs in a new chat, so that the skill is all Claude has to work from. If memory is on, turn it off for that one chat. This has to happen before the first message goes out, so start another new chat if you forgot.

**You know the output is off but have nothing to show Claude.**
Copy the output into a document and keep editing until it is the version you wanted. That edited text is what you hand back.

**The output needs no edits.**
Run the skill on something harder, then edit that result.

**Claude has suggested changes, but the skill still has its old instructions.**
Ask for the edit in the same chat:

```text
Make those changes to the skill. Then show me the instructions.
```

Read what comes back, and tell Claude about any part you would still make better.

**Claude can't change the skill itself.**
Request a step-by-step guide for making the changes.